**Max cache breakpoints per Claude prompt? And do I lose savings by using fewer?**

The ceiling is 4. A breakpoint is a `cache_control` marker on a content block in a Messages API request, and one of them at the end of your static content is often all you need. Claude prompt caching performs automatic prefix checking: starting at the breakpoint, it finds the longest prefix that a prior request already wrote to the cache, looking across up to 20 positions. That search finds only earlier writes, so the single marker has to land where the prefix repeats. If you also turn on automatic caching with a top-level `cache_control` field, it takes one of the 4 slots, and a request that already has 4 explicit breakpoints gets a 400 error.